**Upload to localhost, no prompt. Bug?**

*Claude Desktop 3P, local Code session, not in Auto mode or bypass permissions mode. Claude uploaded a project file to my dev server in the built-in browser without asking.*

That is expected behavior if the page was on `localhost` and the file came from the session's folders. In Claude Desktop on third-party (3P), most such uploads skip the user's approval in every permission mode, not just in **Auto mode** and bypass permissions mode. Choosing a different mode therefore won't give you a prompt for most of them. An administrator's site lists don't limit uploads to `localhost` either. These uploads need Claude Desktop 19.39161.0 or later and might not be available under the Enterprise Admin Console.